**Matching task difficulty to the upper effort levels**

Most applications want a sensible mix of token usage and intelligence, and Claude Sonnet 5 supplies that at its default effort level, `high`. The toughest coding and agentic jobs call for one step more, and the recommendation there is extra high effort, written `xhigh`. Where the goal is the greatest capability possible, with token spending left unconstrained, the level is `max`. All three are values of the effort parameter in the Claude API, which trades capability against speed and cost.